A million-token limit was where one investment bank's earlier AI setup stopped working: once the team hit it, API calls failed. The firm had been loading the entire context into each request to a long-context model from a different provider, because it wanted better accuracy than retrieval-augmented generation (RAG) would give. Anthropic's case study describes this as the approach OffDeal used before moving to Claude and the Claude Agent SDK.